Looking up a Zoom account's managed domains or trusted domains is tied to two classic OAuth scopes, `account:read:admin` and `account:master`; `account:write:admin` does not list either API. Updating the account owner, or uploading and deleting virtual background files, follows a different pairing: those three APIs sit under `account:write:admin` and `account:master`. Both pairings come from `classic-scopes.md`, the scope reference in the Zoom plugin within the anthropics/knowledge-work-plugins repository.